Keeping hooks in a dedicated file works in Claude Code only for plugins, which load their own `hooks/hooks.json`. Copying that pattern into a project's or a user's configuration produces hooks that never fire, because Claude Code has no standalone hooks file for those scopes. To make project or user hooks take effect, move the definitions into `settings.json` and put them under its `"hooks"` key.